**A feature the team expected is missing from the plan**

Dana manages a mobile app team whose Claude Code deployment runs through Microsoft Foundry. Developers keep asking about capabilities that colleagues at other companies describe, and Dana wonders why her rollout doesn't cover them.

Five Claude Code features require a Claude subscription: cloud sessions, cloud scheduled tasks, Code Review, Remote Control, and the Chrome extension. The API provider an organization chooses affects which features its developers can use, so this is a planning question tied to that choice.

Any organization deploying Claude Code through Claude Console, Amazon Bedrock, Google Cloud's Agent Platform, or Microsoft Foundry should decide whether developers also need Claude for Teams or Enterprise seats. Dana's next step is to find out which of her developers need any of the five features and plan seats with that list in hand.